Bringing a newly available MCP server into company-wide search takes an entry for its configuration in `.mcp.json`, plus authentication where the server requires it. From then on the search and digest commands detect it through the available tools and include it automatically. This support for any tool connected over MCP is a feature of Anthropic's Enterprise Search plugin, documented in its source-management skill.